`DefaultHttpxClient`, the customizable HTTP client class of the Anthropic Python SDK, accepts a `proxy` argument and a `transport` argument. When the two are supplied together, `proxy` takes precedence: requests go through the proxy, and the transport isn't used for them. The configured client reaches the SDK through the `http_client` argument of the `Anthropic` constructor.